**Why npm install scripts stopped running for Claude Code plugins**

Install scripts shipped in an npm package are no longer executed when that package is installed as a Claude Code plugin. This behavior dates from Claude Code 2.1.275, which changed how plugins from an npm source are retrieved. Such plugins now have their integrity verified, and the fetch itself is done with `npm pack --ignore-scripts`.